A fitness-app company gets Claude through a cloud platform and wants its workout-plan agent to run tools on its own machines. Following a walkthrough written for the Claude API, a developer generates an environment key in the Claude Console and copies it to the worker host. On her laptop she sets a Claude API key to create sessions.

Neither credential fits her setup. For Claude Managed Agents (beta) on Claude Platform on AWS or on Claude Models on Google Cloud (Anthropic managed), Console-generated environment keys don't work. The worker, the process that serves a self-hosted environment's queue, authenticates with the platform's own credentials: AWS IAM (SigV4) or an API key generated in the AWS Console on AWS, and Google Cloud credentials on Google Cloud. Her laptop's calls, such as creating sessions and reading queue stats, also use the platform's credentials in place of a Claude API key.